# Practice problems on Claude Managed Agents skills, with answers

In Claude Managed Agents, a skill is a reusable bundle of workflows, context and best practices that makes a general-purpose agent a specialist. The problems below refer to this Python SDK call:

```python
agent = client.beta.agents.create(
    name="Slide Review Agent",
    model="claude-opus-5-6",
    system="You review sales presentations.",
    skills=[
        {"type": "anthropic", "skill_id": "pptx"},
        {"type": "custom", "skill_id": "skill_abc123"},
    ]
)
```

**1. Classify the two entries in `skills`.**
The first is a pre-built Anthropic skill, identified by its name. The second is a custom skill that the organization built with the Skills API, identified by its `skill_id`. It leaves out `version`, which is optional.

**2. The system prompt never mentions either skill. Is an instruction missing?**
No. The agent uses a skill automatically when it is relevant to the task. The same holds for a skill that arrives by the other route, a GitHub repository mounted on the session.

**3. A script that manages the definition of `skill_abc123` needs which beta header?**
None. The Skills API, which manages custom skill definitions, is out of beta. The value `managed-agents-2026-04-01` belongs to agent creation, which is a separate API.

**4. A session involves three agents. A teammate budgets 1,500 skills, reasoning that each agent gets 500. Is the arithmetic sound?**
It is wrong. The maximum is 500 skills per session, and skills are counted once across all of the session's agents. Adding agents does not raise the ceiling.